**Where do filter values for people come from?**

Filtering Claude Compliance API data by person requires a `user_...` ID. The Activity Feed takes it in `actor_ids[]`; chat and message retrieval and the remote session list take it in `user_ids[]`. In eDiscovery work the usual sequence is to obtain the IDs, keep those that match your own external records, and then run chat and project queries with them. The IDs are supplied, one organization at a time, by List organization users.